**"Best practices for using vision with Claude" (Claude Cookbook)**

"Best practices for using vision with Claude" is a Python notebook in the Claude Cookbook, written by Alex Albert and published on May 8, 2024. It gathers tips for getting the best performance from Claude on images. Three of its techniques are role assignment combined with step-by-step thinking, visual prompting (writing the prompt inside the image itself), and few-shot examples (sample questions with answers placed before the real question). Its code calls the model `claude-opus-5-5` through the Anthropic Python SDK.